A data analyst asks Claude Code to look through a very large exported log file. On earlier versions, an attempt to read the whole file at once ended in a hard error because the file was bigger than the token limit, and nothing from the file came back.

Starting with Claude Code 2.1.145, the Read tool, which Claude Code uses to open files, handles this case differently. When a whole-file read exceeds the token limit, the tool returns a truncated first page together with a "PARTIAL view" notice. The analyst's request therefore yields the beginning of the file instead of a failure. The notice signals that what came back is only part of the file, so the returned text should not be taken as the complete log.